The owner of a small garden centre already knows he can get help writing individual posts. His question is whether the same tool can also keep his collections tidy, show what is planned for the month, and tell him how earlier posts performed.

The MakeBox for Pinterest plugin for Claude goes beyond creating Pins, according to its marketplace listing. It covers Pinterest boards and the sections inside them, a content calendar, and analytics and trends. A visual workspace in the chat is also part of it. Each need has a matching component: manage-boards organizes boards and sections, plan-pin-schedule handles the calendar, pinterest-insights reads analytics and trends, and pinterest-workspace opens the visual panel when the client supports MCP Apps. The garden centre owner can therefore handle organizing, planning and review through the one plugin.